**We reviewed a flagged Case on Bedrock and the misuse is real. How do I say so in the response file?**

In your Enterprise Frontier Safeguards (EFS) Safety Case response on Amazon Bedrock, the JSON file saved as `review-responses/CASE_ID.json`, give `determination` the value `violation`. Then fill `policy_categories` by copying categories from the Case file. Include only those that your review confirmed, with a maximum of four. When none of the Case's categories describes what you found, use `other`:

```json
{
  "schema_version": 1,
  "case_id": "<id from the Case file>",
  "submitted_at": "2026-12-17T19:12:40Z",
  "determination": "violation",
  "policy_categories": ["other"],
  "verdicts": []
}
```